An engineering manager wants to break down Claude Code usage by repository and see which releases his teams run. His dashboard has no such labels, so he has been asking around in chat.

Those attributes exist in Claude Code's OpenTelemetry metrics and events, but they are left out by default. Three cardinality control variables default to `false`:

- `OTEL_METRICS_INCLUDE_VERSION` adds `app.version`.
- `OTEL_METRICS_INCLUDE_ENTRYPOINT` adds `app.entrypoint`.
- `OTEL_METRICS_INCLUDE_REPOSITORY` adds the `vcs.*` repository identity attributes and requires Claude Code v2.1.269 or later.

Each is switched on with `true`:

```bash
export OTEL_METRICS_INCLUDE_VERSION=true
export OTEL_METRICS_INCLUDE_ENTRYPOINT=true
export OTEL_METRICS_INCLUDE_REPOSITORY=true
```

For his two questions, the version and repository variables are enough. Anyone on a release older than v2.1.269 must update before repository attributes can be included.